Strict tool use, turned on with `strict: true` on tools in the Claude API, uses the same grammar pipeline as structured outputs, the feature that makes responses follow a JSON schema. The qualified zero data retention (ZDR) terms of structured outputs therefore cover it too. Prompts and Claude's outputs are not stored, only the JSON schema is cached (for up to 24 hours since last use), and restrictions apply to Covered Models.